An engineer at a sports ticketing platform discovers that the connect token and setup token for a Claude Enterprise MCP tunnel may both be in someone else's hands. The Owner is still logging in, and her instinct is to kill the containers this second.

Doing so could help the attacker. If the legitimate tunnel stack goes down first, an attacker's tunnel client could end up as the only one connected. The compromise response fixes the order for this reason: the Owner archives the tunnel, which closes its connections, and only then does the engineer stop the stack.

Once the Owner confirms the archive, the stop happens immediately. The stop commands cut any open calls. While waiting, the engineer's job is to save the logs to `~/tunnel-logs.txt`, taking no more than 1 minute.